**Q: When I chat with Claude Opus 5.5 on claude.ai, I assume there are standing instructions behind the conversation. Those are secret, right?**

They're public. The standing instructions you mean are the system prompt, and Anthropic publishes the one that Claude Opus 5.5 uses on claude.ai and the Claude apps. You'll find it in the Claude Platform release notes:

https://platform.claude.com/docs/en/release-notes/system-prompts/claude-opus-5-5

Two details tell you what that page covers. The URL ends in `claude-opus-5-5`, the model's ID on the Claude API, and the prompt shown there is the one for that model version. The products it describes are claude.ai and the Claude apps, so it matches the chats you're asking about. Claude Opus 5.5, released September 22, 2026, is now a legacy model, and Claude Opus 5.6 is the current Opus model.